Training by third-party AI providers on customer data is ruled out by two sets of contracts at one security company: the agreement with its customers bars it, and the agreements with the providers themselves also prohibit it. The certifications that company holds are SOC 2 Type II and ISO 27001, 27701 and 42001. The company is Doppel, the social engineering defense platform profiled in an Anthropic case study.